A furniture retailer's assembly helper calls Claude through Microsoft Foundry. The developer already placed a cache marker on the long instruction manual at the start of each prompt, and now wants the growing chat below it cached too, without giving up that carefully placed marker.

Both can be used at once. Automatic caching for the Messages API was released on February 19, 2026, and was available on the Claude API and Microsoft Foundry. It was switched on with one `cache_control` field in the request body, which cached the last cacheable block and moved the cache point forward as the conversation grew.

The launch did not replace block-level cache control, where caching is set on individual blocks. The two worked alongside each other for fine-grained optimization. The retailer can leave its block-level setting on the manual and add the request-level field for the chat.